Someone who needs to get a document drawn up, sent for signature and then tracked can do those steps while talking to Claude. The Claude Marketplace entry that offers this is PandaDoc, whose tagline covers creating, sending, signing and tracking documents. It is installed through the listing's "Add to Claude" button.